**SDK re-exports: `DefaultHttpxClient` and its siblings**

`anthropic.DefaultHttpxClient`, `anthropic.DefaultAsyncHttpxClient`, `anthropic.DefaultAioHttpClient` and `anthropic.Timeout` are available directly from the `anthropic` Python package. In 1.x all four are unchanged and already based on `httpx2`, the `httpx` fork that the SDK now uses. They are the preferred choice whenever they let a module do without an `httpx` or `httpx2` import:

```python
from anthropic import Anthropic, DefaultHttpxClient

client = Anthropic(
    http_client=DefaultHttpxClient(proxy="http://proxy.example"),
)
```